**Q: I'd like each team lead to control only their own team's shared Claude budget. Who is allowed to set these, and can I restrict access by team?**

Pooled group budgets, which give a group one shared monthly amount, are in beta for Claude Enterprise plan organizations. Primary Owners, Owners, and custom roles with the Billing permission set to "Can manage" can set them in Organization settings > Usage.

Restricting access by team isn't possible in the beta. The Billing permission applies across your whole organization, so anyone who can edit one group's pooled budget can edit every group's pooled budget. A team lead in a custom role with Billing set to "Can manage" could therefore change other teams' pooled budgets too.